A manufacturing company has some laptops on an old Claude Desktop on 3P build, and its LLM gateway rewords provider errors. Farid, the desktop support technician, notices that people on the old build lose whole conversations, with every message failing after the first error.

The version boundary is Claude Desktop 18.19841.1. The error involved is the provider's rejection of thinking blocks, which can occur on models with preserved thinking when the content before a block has changed. In versions earlier than 18.19841.1, if the gateway changes that rejection's status code or replaces its message, each later message in the conversation fails. From 18.19841.1 on, the session recovers in some of these cases, such as a `422` that keeps the provider's message.

Farid asks the gateway team to forward the rejection unchanged, because then the session removes the earlier thinking blocks and retries.